**Two models, three points apart**

For an insurance-glossary chatbot, a developer is ready to pick the Claude model that leads by a few points in Anthropic's "Optimizing for cost and intelligence" page, with no trial of their own.

The gap may not carry over. Many of the benchmarks on that page are public, so models might have seen the tasks during training. Exposure can raise scores and alter costs, and it can do so by different amounts for different models and settings. A ranking or a cost ratio could therefore look different on unseen work.

Anthropic says to treat the comparisons as a guide and confirm them on your own tasks. Use the page to shortlist candidates, run each on a set of real glossary questions, and compare cost per completed task rather than price per token.